The layers of a workflow run in Claude Managed Agents (beta) number three. At the top is the run, a single execution of a workflow (a program an agent wrote to run many agents), which the server carries out in the background. Below it are phases, named stages such as "Read the contracts" into which the workflow can divide its work. At the bottom are agent threads: every agent works in a session thread of its own, created by the server when the workflow needs it.